A multiagent roster in Claude Managed Agents (beta) lists the agents a coordinator can spawn, and it accepts up to 20 entries. No more than one of them may be `{"type": "self"}`, the coordinator itself. The cap counts entries, and each listed agent can be spawned many times, within the session's limit of 25 child threads. This Python SDK value, using agents created earlier, fills three slots:

```python
multiagent={
    "type": "multiagent_20261001",
    "subagents": {
        "type": "enabled",
        "predefined_agents": [reviewer.id, test_writer.id, {"type": "self"}],
        "inline_agents": {"type": "disabled"},
    },
}
```